A machine learning engineer runs a first test of an AI marker and finds that it agrees with expert graders far less often than hoped. She asks whether a weak start means the idea is dead. Pratham's experience with its Anytime Testing Machine, which uses Claude to grade practice exams, began in a similar place: grading accuracy started at around 30% when measured against expert-reviewed benchmarks. Anthropic and Pratham teams met one to two times per week over several months, both to integrate the model and to calibrate every stage of the pipeline. Through iterative prompt refinement and evaluation design, they brought accuracy to roughly 80%, meaning alignment with content experts on rubric-based scoring. These figures come from the Claude customer case study on Pratham.